An operations manager at a nursing home group has booked a single 30-minute meeting to apply a new Claude Enterprise setting and get developers working in the cloud right afterward. The group handles protected health information and has a Business Associate Agreement with Anthropic.

The schedule is too tight. After the Primary Owner applies the unified HIPAA configuration, the organization should wait at least 1 hour before an Owner turns on Claude Code cloud sessions or Remote Control. No separate timer is needed: while the hour runs, the **Unified HIPAA configuration** row at **Organization settings > Data and privacy** shows when it ends. An organization with Zero Data Retention for Claude Code sees **Cloud features aren't available yet** in that row instead of an end time, and starts only once that message is gone.